Three weeks before a Model Context Protocol (MCP) release, Sanjay finds wording that makes clients and servers unable to work together. He starts writing a full formal proposal and looking for someone to sponsor it.

He is past hard freeze, 1 month before release, so the critical fix procedure applies. A critical fix needs no separate SEP (MCP's reviewed proposal), no sponsor, and no meeting presentation. The primary release manager coordinates it through a regular pull request and confirms that it meets the hard-freeze criteria: a critical security vulnerability, or a correctness or interoperability defect that blocks the release.

The pull request has to document four things:

- the defect
- why the fix cannot wait for the next release
- the smallest change that fixes the defect
- the effect on SDKs and release artifacts